Having Claude create a task, put an event on the calendar, write a note, enter time or an expense, or message a client via the MyCase client portal requires the Advanced MyCase plan. On that plan, adding and updating records is part of what the 8am MyCase plugin offers; the plugin links Claude to MyCase, 8am's legal practice management software. Even so, deleting records and recording or moving payments remain outside what Claude can do.